**Q: Consumer app, mostly individuals. Will the ones with no Claude organization get blocked at the Claude sign-in step?**

The lack of an organization won't block them, provided two things hold. Your app asks only for the basic details (the account identifier, the email address, and the name), and the app isn't limited to your organization. Under those conditions, signing in with Claude, which is in beta, doesn't require the user to have a Claude organization.

An app that is limited to your organization is the exception, and the statement above doesn't cover it. Separately, you as the developer do need a Claude Console organization on the first-party Claude API (`api.anthropic.com`) to build the integration.